Four Zoom Docs file operations are split between two classic OAuth permissions. Fetching a file's metadata and listing all of a file's children count as getting basic file info, which is the role of `docs:read`. Creating a new file and modifying a file's metadata count as editing basic file info, and they belong to `docs:write`. The Zoom plugin in the `anthropics/knowledge-work-plugins` repository records this split, following Zoom's developer documentation.